**Q: The fetch tool won't open a page that I know is live. How do I get the agent to load it? Self-hosted Claude Managed Agents, and the tool error is `url_not_in_prior_context`.**

Whether the page is live isn't what that error is about. The `web_fetch` tool retrieves only URLs that come from certain sources, and it refused this one on that basis.

Have your client send the URL to the session in a user message, which is the fix for this error. If the fetch fails even after that, find out whether the page redirects to a different site. When it does, send the final URL in place of the one you started with.